How much an organization may spend on the Claude API in a month, and how many requests and tokens it may use in a minute, both come from a level assigned to that organization. That level is its usage tier. Claude API limits are grouped this way, so a single tier defines a spend limit as well as rate limits.